Production works and staging doesn't. A hotel chain's housekeeping agent talks to `https://rooms.example.com/mcp` happily, while the test copy, pointed at `https://staging.rooms.example.com:8443/mcp` with the same stored login, reaches its server with no token attached.

In Claude Managed Agents, a vault (the Anthropic-managed credential store) ties each MCP (Model Context Protocol) credential to one server URL, its `mcp_server_url`. Three kinds of difference stop a match: the path, the subdomain and a non-default port. The staging address differs in two of them. When no credential matches, the platform still attempts the connection, only unauthenticated, which explains the tokenless requests.

Staging needs its own `mcp_oauth` or `static_bearer` credential whose `mcp_server_url` carries the staging subdomain and port `8443`, in a vault passed through `vault_ids` at session creation. Letter case in the scheme or host, an explicit default port and a trailing slash are normalized away and need no attention.